**Can a scheduled agent still use vaults and the other extras my sessions have?**

*Worried that putting my Claude agent on a timer means a stripped-down setup.*

A scheduled deployment in Claude Managed Agents (beta, header `managed-agents-2026-04-01`) bundles what a session needs: the agent, the environment, and optionally files, GitHub repositories, memory stores and vaults. On top of that it carries two more fields. `schedule` says when to fire, and `initial_events` holds the events that kick off each run. Each firing then creates a session from that bundle.

The environment type limits the extras. Files and GitHub repositories need a cloud environment. Memory stores also work on a self-hosted environment, provided you run an SDK worker and attach them through the API or SDK.